Not every piece of user-generated content needs a verdict the moment it is posted. A product review site, for example, might be content to check the day's reviews later. Where moderation can wait like this, costs can be reduced by placing many reviews in one prompt and asking Claude, through the Claude API, to pick out the ones that warrant moderation. That approach is called batch content moderation, and it is suggested for cases without a real-time requirement.